A research preview MCP tunnel in claude.ai is a tunnel that has its own procedure, upgrading from research preview. The tunnel's page identifies it in one of three ways: the page shows a **Beta** badge, it shows **Beta token**, or it has no **Connect tokens** section. A Claude Enterprise administrator who already has such a tunnel reads the upgrade procedure first, before working through the tunnel stack's configuration settings.